**Checking something before I adapt it: `/competitive-analysis` in the research-agent demo spreads the information gathering over several subagents, correct?**

Correct. In Anthropic's anthropics/claude-agent-sdk-demos repository, the research-agent demo's `/competitive-analysis` slash command tells the agent to "Use multiple researcher subagents" for the research. A Researcher is the demo's subagent that gathers information from the web, using the `WebSearch` and `Write` tools. The command lists five kinds of material for those subagents to cover:

- Company website and official materials
- News and press coverage
- Industry analyst reports
- User reviews and feedback
- Financial information (if public)

The last item is conditional: financial information is covered if it is public.